**Q: I pasted all the MCP Apps quickstart edits into `server.mjs` and ran the typo check. It printed nothing at all. Did it even run?**

Yes, it ran, and silence is the good outcome. The check for a JavaScript MCP server file like the quickstart's `server.mjs` is this command:

```bash
node --check server.mjs
```

It catches typos and prints nothing when the file parses. Run it after the edits that add the MCP App: the helper import, the HTML string, the `registerAppTool` call and the `registerAppResource` call. Confirming that the server advertises the UI is a separate step. Stop the running server with `Ctrl+C`, start it again with `node server.mjs` so it picks up your edits, then send `tools/list` and `resources/read` requests with `curl`.